Cheaper helpers look attractive to the builder of a framework-migration tool, whose coding agent uses Claude Opus 5.5 at `medium` effort on Claude Managed Agents. He plans to add Claude Haiku 5.5 subagents, worker agents that the main agent can delegate to.

He should compare that plan with simply lowering effort first. On an internal Anthropic coding benchmark on Claude Managed Agents, Haiku 5.5 subagents were an alternative to lowering effort, not better than it. Adding them to Opus 5.5 at `medium`, with a short delegation prompt, cut cost per attempt by 32% and the pass rate by about 4 percentage points (95% interval 1.3 to 7.1). A mix of `low` and `medium` without subagents would give about the same pass rate at that cost.

A fair test runs his migrations three ways: Opus 5.5 at `medium`, at `low`, and at `medium` with the Haiku 5.5 subagents.